**Will a per-workspace report miss traffic that never got its own workspace?**

*Some older scripts still run in our default workspace. I'm building monitoring for Claude Platform consumption by workspace and worry that traffic falls through the cracks.*

It's covered. Use the Usage and Cost Analytics API, which tracks usage and costs at the workspace level. The default workspace has a `wrkspc_` ID just as other workspaces do, and this API reports its usage and costs under that ID. When you group by workspace it shows up under its own ID, and you can filter on that ID too. Be aware that the legacy Usage and Cost API behaves differently: its reports show `null` as the `workspace_id` for the default workspace.